**Worked example: getting a token for a Zoom Team Chat bot**

A developer is building a Zoom Team Chat bot whose app needs the `imchat:bot` scope. That is the one case for which Zoom's Client Authorization (Chatbot) OAuth flow is intended. The flow uses the grant type `client_credentials`, and the OAuth flows guide in the partner-built Zoom plugin calls it simpler than Server-to-Server OAuth.

The developer places the app's Client ID and Client Secret in environment variables. The backend joins them as `CLIENT_ID:CLIENT_SECRET`, encodes the pair in base64 for an `Authorization: Basic` header, and sends a form-urlencoded POST to Zoom's token URL:

```javascript
const axios = require('axios');
const qs = require('query-string');

const getChatbotToken = async () => {
  const response = await axios.post(
    'https://zoom.us/oauth/token',
    qs.stringify({
      grant_type: 'client_credentials'
    }),
    {
      headers: {
        'Authorization': `Basic ${Buffer.from(
          `${process.env.ZOOM_CLIENT_ID}:${process.env.ZOOM_CLIENT_SECRET}`
        ).toString('base64')}`,
        'Content-Type': 'application/x-www-form-urlencoded'
      }
    }
  );

  return response.data; // { access_token, expires_in, scope, token_type }
};
```

Zoom's reply holds four fields: `access_token`, `expires_in`, `scope` and `token_type`. The backend sends the `access_token` as a Bearer token on its Chatbot API requests.

An hour later that token expires. The response contained no refresh token, because this flow doesn't issue one, so the backend calls `getChatbotToken()` again and uses the new access token for the next hour. No user takes part at any stage, since the bot's backend authenticates with its own credentials.